Bulk fixes under the catalog-listings skill in Anthropic's anthropics/commerce-agents repository start small. Claude is to show the pattern on one or two listings first and stage the rest, meaning submit them for approval, after the operator (the staff member using the merchant agent) confirms it. The rest go in batches within the per-change item cap, and Claude says how many batches there are. A bulk change contains only the edits the operator asked for; anything else noticed on the way through is offered as a separate proposal.